**Q: I'm on OpenShell 0.1.2 with the docker driver. I can just ingest the supervisor's JSON log files and skip the openshell-policy collector, can't I?**

Not on that setup. Under OpenShell 0.1.2's docker driver the sandbox supervisor does not write those files, so the collector (`agentpolicy collect-audit`), which follows the gateway's event stream, is where the evidence comes from. The openshell-policy reference in anthropics/claude-quickstarts does have a file route for cases where the supervisor writes OCSF JSON, at `/var/log/openshell-ocsf.*.log` with `ocsf_json_enabled`. There, `agentpolicy ingest-ocsf` stores the records the same way the collector does and deduplicates them by `metadata.uid`.